An operations lead at a logistics company wants slow warehouse reports to run without anyone keeping a terminal open. He asks where Claude can hand off such jobs in the cloud.

MCP tasks cover this: long jobs that a Model Context Protocol (MCP) server runs itself. In the cloud they need a claude.ai connector that supports tasks on protocol revision 2026-07-28. Tool calls can become tasks in four places:

- Claude Code cloud sessions he starts himself in Anthropic-hosted environments
- Claude Code cloud scheduled tasks he creates himself and runs in Anthropic-hosted environments
- New sessions started with the **Cowork** option in the message box that run in the cloud
- New chats in the unified Claude experience on Pro, Max, Ultra, Team, and Enterprise plans

Chats and Cowork sessions in organizations with HIPAA or zero data retention enabled are an exception and get calls without tasks.